When a Zoom Meeting SDK app cannot get into a meeting, the remedy depends on the error text. Contacting the host is the answer when the host has locked the meeting ("Meeting locked"). Checking the meeting password addresses a mismatch ("Wrong password"). Verifying that the meeting exists addresses a bad meeting number ("Meeting not found"). Regenerating the signature on the server addresses a malformed or expired JWT ("Invalid signature"). These pairings, each given as a possible cause, come from the join-failure table in the Zoom plugin's Meeting SDK troubleshooting guide.